`prefix_mismatch_behavior` controls how the Claude API handles a request that fails the prefix check on models with preserved thinking. That check fails when `system`, `tools` or an earlier message changed ahead of a thinking block. The setting selects one of two outcomes: the request gets a 400 error, or the API drops the thinking blocks that failed. Choosing the drop is not free, since dropping thinking carries a cost.